# Questions from a network team: what does a pinned proxy miss?

These answers apply to Claude Desktop on 3P when `egressProxyUrl` or `egressProxyPacUrl` is set in managed configuration. That pinned key supplies the app proxy, which falls to the OS proxy settings only when neither key is present.

**An engineer's SSH remote Code session doesn't appear in the pinned proxy's logs. Is that expected?**
Yes. The agent on the remote host inherits nothing from the device: no pinned key, no OS proxy settings, and no proxy variables from Claude Code managed settings installed locally. It uses the host's network route and whatever Claude Code managed settings exist on the host.

**Why do app updates still reach outside the pinned proxy?**
On macOS and Windows, two components take part. The app contacts the update hosts through the app proxy, but the platform's updater uses the OS proxy settings. Allow the update hosts on both. Setting the OS proxy on the device, or distributing updates yourself with `disableAutoUpdates`, keeps updates off a direct path.

**Does our EDR sensor pick up the key?**
No. An endpoint detection and response sensor running in Claude's virtual machine is given no proxy settings by the app.

**Which helper scripts get proxy variables?**
A plugin marketplace's `credentialHelper` does: it receives `HTTPS_PROXY` and `HTTP_PROXY` for the marketplace's host, unless the environment that starts Claude Desktop already defines proxy variables. `inferenceCredentialHelper`, `bootstrapHeadersHelper`, and the helper scripts in `managedMcpServers` entries do not. They see only the app's environment, so set a proxy inside any such script that needs one.